`message.result` holds the final result of a `query()` run in the Claude Agent SDK. A Python program iterates the messages and prints only when `hasattr(message, "result")` is true, and TypeScript uses `if ("result" in message) console.log(message.result)`. The printed text does not confirm that Claude delegated to a subagent, a separate agent instance, rather than answering directly. Confirming delegation requires detecting the subagent invocation separately.

```python
import asyncio
from claude_agent_sdk import query, ClaudeAgentOptions


async def main():
    async for message in query(
        prompt="Review the authentication module for security issues",
        options=ClaudeAgentOptions(allowed_tools=["Read", "Grep", "Glob", "Agent"]),
    ):
        if hasattr(message, "result"):
            print(message.result)


asyncio.run(main())
```